**If my team drops SpecSheriff and runs its removal skill, we lose the specification we wrote along with it, don't we?**

No, the specification stays. The skill in question is `spec-remove`, part of the SpecSheriff plugin for spec-anchored development in the Claude marketplace. It is the reverse of `spec-init`, the skill that sets a repository up for SpecSheriff. What `spec-remove` takes out of the repository is SpecSheriff's git hooks, the plugin declared for every clone, and its settings. The specification itself is left as it is, so the document your team wrote remains in place after SpecSheriff is gone.